**Any way to silence tracing for one Claude Message Batch? I don't need a span per request.**

Yes. The Claude API emits an `anthropic.messages.create` OpenTelemetry span when it processes a request in a Message Batch, and you can turn those spans off batch by batch. Send the batch's create request with a `traceparent` header in which the sampled flag is off, for example:

```
traceparent: 00-4bf92f3577b34da6a3ce929d0e0e4736-00f067aa0ba902b7-00
```

If you create the batch through the Anthropic SDK, the sampled flag follows your application's sampler. In that case the sampler's decision for the create request determines whether the flag is off.